**Changing text editor versions can change the tool name**

A developer who switches a text editor definition from the `20250124` version to the `20250429` or `20250728` version in Claude's beta Messages API has to update the name along with the type. The value `"str_replace_editor"` goes with `text_editor_20250124`. The value `"str_replace_based_edit_tool"` goes with `text_editor_20250429` and with `text_editor_20250728`, so a move between those two keeps the same `name`.

```json
{
  "type": "text_editor_20250728",
  "name": "str_replace_based_edit_tool"
}
```